Reversing a rule that was itself introduced mid-session needs no edit to the history. Say an application told Claude Opus 5.6 at turn five to target Python 3.10, using a `role: "system"` entry in `messages`, and now wants Python 3.12. It appends another entry with the same role after the latest `user` turn and leaves the first one untouched. The newer instruction governs, because the Claude Messages API gives later mid-conversation system messages precedence over earlier ones whenever their instructions conflict.